**Q: Could someone show me the shortest way to start a self-hosted worker for a managed agent in Python? I have my own `deploy` tool that I'd like to add to the standard ones.**

With the Anthropic Python SDK, build the beta worker on an async client and call `.run()`, which loops until the task is cancelled:

```python
import os
from anthropic import AsyncAnthropic
from anthropic.lib.tools import beta_async_tool
from anthropic.lib.tools.agent_toolset import beta_agent_toolset_20260401

client = AsyncAnthropic()


@beta_async_tool
async def deploy(target: str) -> str:
    ...


await client.beta.environments.work.worker(
    environment_id=os.environ["ANTHROPIC_ENVIRONMENT_ID"],
    environment_key=os.environ["ANTHROPIC_ENVIRONMENT_KEY"],
    workdir="/workspace",
    tools=lambda env: [*beta_agent_toolset_20260401(env), deploy],
).run()
```

`tools` accepts either a list or a function of each session's `AgentToolContext`, the object that manages the workdir and skills (`env` above). Omit it and you get `beta_agent_toolset_20260401(env)`. That set includes `bash`, which runs unrestricted host commands, so run the worker in a container or similar isolation boundary.